Parts of a prompt often age at different speeds: an assistant's tools may stay the same for months while its context is replaced every day. Elsewhere, a conversation may grow so fast that its final marker ends up 20 or more blocks beyond the last cache write, outside the lookback window. A developer may also simply want tighter control over what gets cached. On the Claude Messages API, all three needs point to the same prompt caching feature: defining several `cache_control` breakpoints, up to a maximum of 4.